**Making one version the company standard**

Rashid administers developer tools for a retailer with forty engineers. Several repositories have their own `deploy` workflow for Claude Code, and some engineers keep private copies under that name too. He has been messaging people to ask them to delete their versions.

He doesn't need to. In Claude Code, when skills, subagents, or MCP servers share a name, only one applies. Skills are reusable instructions and workflows, subagents are isolated workers with their own context, and MCP servers connect Claude to external services. If the organization deploys one through managed settings, Claude Code uses it over any that a person saved for themselves or in the project.

Once Rashid deploys the `deploy` skill through managed settings, it takes precedence over same-named copies. CLAUDE.md files and hooks work differently, since all of them apply across levels.